`outcome_evaluation_start_id` is not always a usable event ID. Claude Managed Agents (beta) includes it on `span.outcome_evaluation_end`, where it normally holds a value like `sevt_01def...`. If a `user.interrupt` stops an outcome (a rubric-graded task) before evaluation started, the field is an empty string and `result` is `interrupted`. Code must test it before using it as a lookup key.

```python
# Python; starts_by_id is the app's own dict of start events
start_id = event["outcome_evaluation_start_id"]
start = starts_by_id[start_id] if start_id else None
```